**Zero scores caused by someone else's traffic**

Eval cases can score zero for reasons unrelated to the Claude-powered app under test. In an environment where quota is shared, another user's surge of requests can land in your results as zeros. The pitfall appears when the eval runner is at maximum concurrency and retries without jittered backoff. During eval hill-climbing, check the retry logic before pushing concurrency to the rate limit, and rule out this pattern, known as a hot retry loop.